An engineering manager at an online retailer has a team that now writes much of its API code with AI help. Her worry is that a single security check at the end is not enough, and she wants something that keeps checking as the work moves toward release.

The 42Crunch API Security Testing plugin for Claude Code is designed for AI-assisted development workflows like hers. Its Claude marketplace listing says it provides continuous guardrails through a loop with four stages:

audit->scan->remediate->validate

Because the stages form a loop, validation follows remediation, so the process does not end at the point where a fix is made. The listing claims that this loop ensures APIs meet enterprise security standards before deployment, which is the point in her team's process where she wants the assurance to arrive.